**Is a setup token required to rerun MCP tunnel setup?**

You can often rerun the setup component of a Claude Enterprise MCP tunnel without a valid setup token. One is needed only if you obtained it for the correct tunnel during the fix. The rerun applies to installs whose server certificate setup issues: a wrong domain and a wrong ID both call for removing the stored domain first and then running setup. After a failed run, fix the setup error and issue the same command, or start the same sync, again. Research preview tunnels must be on release 3.0.0 or later.